A conference organizer's agenda builder arranges talks with Claude Opus 5 and consults Claude Fable 5.1 on tricky room clashes. The developer plans to upgrade only the model that arranges the talks and asks whether the consulting model can stay.

It can't. This setup is the advisor tool, which is in beta: the executor does the work, and the advisor supplies advice. Which advisors are allowed depends on the executor.

| Executor | Accepted advisors |
|---|---|
| Claude Opus 5 | Several, including Claude Opus 5 and Claude Fable 5.1 |
| Claude Fable 5.2 | Only Claude Fable 5.2 or Claude Mythos 5.2 |

Pairing a Claude Fable 5.2 executor with Claude Fable 5.1, or with any other advisor outside those two, returns a 400 error. Claude Mythos 5.2 is available only to organizations verified through Anthropic's verification programs, so an unverified organizer picks Claude Fable 5.2.